A Linux project built on the Zoom Video SDK keeps its binary dependencies together. The main SDK, `libvideosdk.so`, comes from the SDK tarball. Next to it sit `libcml.so`, which is marked required, `libmpg123.so`, the audio codec, and `cpthost`, the host binary. The Qt5 dependencies join them: `libQt5Core.so.5`, `libQt5Gui.so.5`, `libQt5Network.so.5`, `libQt5Qml.so.5` and `libQt5Quick.so.5`. In the layout from the Zoom plugin's `video-sdk/linux` skill, the folder for all nine files is `lib/zoom_video_sdk/`.